Dmitri built a small local tool server that Claude Code talks to, and it writes a log tagged with the session it belongs to. His hooks write logs too. When he picks up an earlier conversation, he wants both sets of logs to carry the same identifier so that he can line them up without comparing timestamps.

His server is a stdio MCP (Model Context Protocol) server, and the identifier he needs is `CLAUDE_CODE_SESSION_ID`. Claude Code 2.1.163 (June 4, 2026) changed stdio MCP servers so that on `--resume` they receive the same `CLAUDE_CODE_SESSION_ID` as hooks and Bash.

After updating to 2.1.163 or later, Dmitri has the server tag its log lines with that value. In a session reopened with `--resume`, the tag matches what his hooks and Bash commands see.